The three 5.5 models, Claude Opus 5.5, Claude Sonnet 5.5 and Claude Haiku 5.5, appear on every platform list for compaction and preserved thinking. This beta lets thinking blocks remain valid in turns kept after the API summarizes older messages. The lists in question belong to the Claude API, Claude Models on Google Cloud (Google managed), Microsoft Foundry (hosted on Anthropic and hosted on Azure), Amazon Bedrock and Claude Platform on AWS. Each of the other six supported models is missing from at least one platform.